Nine tools come with one Claude marketplace plugin for working with meeting transcripts and summaries. Five have names that begin with "get": `get_generation_status`, `get_meeting`, `get_meeting_artifact`, `get_transcript` and `get_transcript_excerpts`. Two begin with "list", namely `list_meeting_artifacts` and `list_recent_meetings`. The remaining pair are `search_meetings` and `expand_transcript_excerpt`. This set belongs to Tactiq, a plugin that covers Google Meet, Zoom and Microsoft Teams meetings.